To get the cash flows that a DCF (discounted cash flow) valuation discounts, start from NOPAT (net operating profit after tax), add back depreciation and amortization, then deduct capital expenditure and the change in net working capital; the result is Unlevered FCF. The working capital line scales with the year-over-year change in revenue, as in `=(E29-D29)*$E$23`, whereas D&A and CapEx scale with revenue itself. That is the free cash flow build in the dcf-model skill from Anthropic's financial-services repository.